When a project moves to a new Claude Platform workspace, an existing profile in the Anthropic CLI (`ant`) can follow it, but a config edit is only half of the work. Credentials already issued for that saved login are untouched by the edit. First write the new ID with `ant profile set workspace_id wrkspc_01... --profile <name>`. A token for the new target arrives with the second step, which is running `ant auth login` again under that profile.